**Shorter lead-ins before tool calls**

A chat app on the Claude API displays the sentences that Claude writes ahead of its tool calls, and the developer would like them briefer. The app should still avoid parsing them for a set pattern: phrasing and approach differ between responses, so they are ordinary assistant-generated text as far as code is concerned. Their style and content can be influenced, though. The two means of doing so are the system prompt and `<examples>` supplied in prompts.